**Q: Claude Code says it can't refresh my login since another process is refreshing it. What should I try first? I'd prefer not to shut everything down.**

Start by waiting: try again in a minute. The error means your saved claude.ai login expired while a different Claude Code process on your machine held the shared refresh lock, or exited and left it behind. Should another process complete the refresh first, your session uses the renewed login with no further work.

Only if the message keeps coming back do you need to close things. Shut your other Claude Code windows and processes, then retry. If it still appears when no other Claude Code process is running, run `/login`.